**A retired model's 404 in the claude-quickstarts browser demo**

Requests to the retired model `claude-3-5-sonnet-20241022` return 404, and Anthropic's browser-use-demo in anthropics/claude-quickstarts was still naming it until 9/29/26. The error did not surface because the code swallowed it, just as it swallowed a `TypeError` caused by passing `temperature`, a failure that forced a fallback to plain text search. The demo's changelog records the switch to `claude-sonnet-5-5` in `browser_use_demo/tools/browser.py`, for the browser tool's `find` action.